**My manager wants a quick rundown: what actually changes on paper between Claude Opus 4.6 and Claude Opus 5.6?**

The size limits stay the same. Both models have a 1M-token context window and a 128K-token max output on the synchronous Messages API. Four things differ:

- **Price:** Claude Opus 5.6 costs $4 input / $20 output per million tokens, down from $5 / $25 on Claude Opus 4.6.
- **Reliable knowledge cutoff:** October 2026 on Claude Opus 5.6, May 2025 on Claude Opus 4.6.
- **Thinking:** Claude Opus 5.6 has adaptive thinking, where the model decides how much to think, always on. Claude Opus 4.6 supports adaptive thinking, with extended thinking deprecated.
- **Default effort on the Claude API:** `medium` on Claude Opus 5.6, `high` on Claude Opus 4.6.

Claude Opus 5.6 is the current Opus model, while Claude Opus 4.6 is legacy.